**Q: Right now my Java request handler builds a brand-new agent every time a user clicks "run". Is that how Claude Managed Agents is meant to work?**

No. The minimal flow has two steps, and only the second belongs in a request handler. First, `client.beta().agents().create(...)` takes an `AgentCreateParams` and returns an agent, which is a reusable, versioned object holding the model, system prompt and tools. Second, `client.beta().sessions().create(...)` takes a `SessionCreateParams` and starts a session that points at that agent. Run the first step during setup, store the agent ID, and reuse it for every session. Both calls sit under the SDK's `beta()` namespace.

```java
// Request path: agentId and environmentId were stored at setup
var session = client.beta().sessions().create(SessionCreateParams.builder()
    .agent(agentId)
    .environmentId(environmentId)
    .build());
```